Claude can reorganize a gift list by store type on request. Its shopping list starts out organized by recipient, which means items from a single store are spread across several people's sections. After the ideas are generated, the user asks Claude to regroup them by store type. Everything needed from Target, for example, then appears in one place for the shopping run.